# Questions and answers on Claude Enterprise spend controls

These answers apply to Claude Enterprise organizations on usage-based billing, where the Owner or Primary Owner can change spend controls.

**What can I adjust to manage spend?**
You have spend limits and model settings. A spend limit says how much can be spent and who can spend it. Model settings influence the number of tokens a task uses as it runs.

**Do both attach to the same set of people?**
They are scoped differently. You can set spend limits by group, while model settings can be set by custom role.

**Should I set limits low?**
Both directions have a cost. A lower amount keeps you close to plan, yet it can pause members partway through work they rely on Claude for. A higher amount avoids the interruption, yet spend can build up before you've looked at where it is going. Let your usage and spend data guide the amount for each group.

**Does usage stop exactly at the limit?**
Not always. It can go slightly over before it pauses.

**How do I gather evidence before changing a group's limit?**
Let each answer lead to the next place to look. The Usage page shows which group spends the most time at its limit. A smart report, which Claude writes from a sample of sessions, can be scoped to that group to show what it is working on and the spend attached. A survey sent to the same group asks what the work is worth to them. Smart reports are off by default, and they aren't designed for, and shouldn't be used for, evaluating individual performance or making employment decisions.